Three friends who build on Claude compare notes over lunch. One has written an integration, one sells a finished application, and one runs a small consultancy. Each wants Claude customers to be able to find their work.

Claude Marketplace gives each of them a different route, matching its three categories. According to Anthropic, the friend with the integration can list a connector or plugin built on MCP and Agent Skills. The friend with the application can apply to list a Claude-powered product; this route is an application, not a direct listing. The consultant can join the Claude Partner Network to appear as a service partner. So the choice depends on what is being offered: list a connector or plugin, apply for a product listing, or join the Claude Partner Network.